**Q: I run a support team on Intercom, and we're slow getting from "user complains" to "bug fixed." What does connecting Intercom to Claude give us?**

With the Intercom Integration, you can chat with Claude to identify patterns and debug using Intercom's conversation history and user attributes. Anthropic's May 1, 2025 announcement of Integrations, which connect apps and tools to Claude, described this as managing the entire workflow from user feedback to bug resolution in one conversation. The announcement also noted that Fin, Intercom's AI agent, had become an MCP client. MCP is the Model Context Protocol, an open standard connecting AI apps to tools and data. As an MCP client, Fin can take actions like filing bugs in Linear when users report issues.